**I run estimates for a small contractor and I'm new to Claude plugins. Our drawings come in as PDFs. What would the Assemble Pro plugin actually let me do with them?**

According to its Claude marketplace listing, the Assemble Pro plugin covers three tasks. First, you can measure PDF drawings, which is the takeoff step of construction work. Second, you can price jobs from your own library. Third, you can build estimates and send them in Assemble.

The listing puts it in one line: "Construction takeoff and estimating: measure PDF drawings, price jobs from your library, and build and send estimates in Assemble." Since your drawings already arrive as PDFs, they are in the format that the listing names for measuring. The plugin is made by Assemble Pro and is marked Anthropic verified.